**Using your own framing or starting vague**

To get a causal chain that follows an organization's own framing instead of a generic one, paste an existing formal logic model or a grant narrative paragraph into the chat. Claude treats the pasted text as optional context for the theory-of-change diagram, the boxes and arrows that link a program's inputs to its impact. There is a tradeoff to weigh first: a looser, vaguer opening often brings out assumptions you weren't aware of holding.